Trials of drugs and biologics may need closer monitoring for particular reactions. An immunotherapy study watches for pneumonitis, colitis, hepatitis, endocrinopathies, dermatitis and neuropathies, while an oncology intervention adds tumor lysis syndrome. Also flagged are hypersensitivity and cytokine release syndrome as infusion reactions, anaphylaxis among hypersensitivity reactions, and the organ-specific toxicities: cardiotoxicity, nephrotoxicity, hepatotoxicity and neurotoxicity. Anthropic's clinical-trial-protocol skill gathers these under subsection 8.3.8, Events of Special Interest.